Why does banning cream backgrounds tend to yield one replacement palette and no real range of designs? A vague request, whether "don't use cream" or "make it clean and minimal," tends to move the model from one fixed palette to a different one. The cause is the persistent default style of Claude Opus 4.8. To get past it reliably, either describe a concrete alternative design or ask for proposed options before anything is built.